This `kubectl` command clears the stored credentials of a Helm-deployed MCP tunnel on Claude Platform (research preview) during teardown:

```bash
kubectl -n mcp-tunnel delete secret \
  mcp-tunnel mcp-tunnel-token mcp-tunnel-cert \
  --ignore-not-found
```

It fits both setup flows. With programmatic access, the setup component created one Secret named after the release. Without programmatic access, the operator created `mcp-tunnel-token` and `mcp-tunnel-cert` manually. Claude Enterprise removes tunnels through separate steps.